**An agent that crashes or gets forgetful**

Priya builds a patent-search agent in Python on the Claude API. Long jobs go wrong in two ways. Some stop dead because the conversation no longer fits the context window. Others finish, but the agent recalls earlier material poorly. The second symptom is context rot: as the number of tokens in the window grows, accurate recall from that context declines, even before the hard limit.

Compaction addresses both. It replaces the older conversation with a model-generated summary once context crosses a token trigger (minimum 50K). Priya enables it with a beta flag and the `compact_20260112` context edit:

```python
betas = ["compact-2026-01-12"]
context_management = {
    "edits": [
        {
            "type": "compact_20260112",
            "trigger": {"type": "input_tokens", "value": 180_000},
        }
    ]
}
```

The summary keeps the substance but loses verbatim detail, and it doesn't persist across sessions. If the bloat were mostly re-fetchable tool output, tool-result clearing, which drops old results, would be cheaper.